**Q: Can I check what's about to be brought in before the Claude Desktop on 3P import actually runs?**

Yes, that's the purpose of step 3, **Review**, in the import wizard of Claude Desktop on third-party (3P). It comes after the steps for claude.ai chats and for local sessions, and it summarizes what will be added. Once the summary looks right, click **Import** to copy everything into your local session store.

A fourth step, **Duplicates**, appears after the import only if an imported project has the same name as one you already have.